**The "is not a recognized model id" error in Claude Code**

```text
Model "Sonnet5" is not a recognized model id. Did you mean 'claude-sonnet-5'?
```

This message means the string handed to a model switch isn't one Claude Code can use as a model. Claude Code refuses the switch, sends no request, and leaves the session on its current model. Three routes can produce it: a call to the Agent SDK `setModel()` method, an app that runs the Claude Code CLI on your behalf (the Desktop app is one), and a model picked from a device connected through Remote Control.